**What `validate-store` does and what a pass looks like**

`validate-store` is a `cma-server` subcommand for self-hosted Claude Managed Agents that creates a test secret under the configured prefix, reads it, and deletes it. The server itself isn't started. Success shows in two ways: the last line says `pass`, and the exit code is `0`. Run it before the first start, and again after any policy change. If your secret manager is Azure Key Vault, run the check against your key vault before you rely on it.